A smart-home assistant on Sonnet 5.5 lowercases room names in each tool call so that "Living Room" matches its device table, then writes the lowercased call back into the history. It also strips trailing blank lines from Claude's replies before storing them.

Both habits put preserved thinking at risk. On the Claude API, a `thinking` block's `signature` records the messages before it, and a replay that no longer matches loses the later reasoning (`drop_block`) or fails (`error`).

When an assistant turn is replayed, `tool_use.input` goes back exactly as the API produced it, and text blocks go back untrimmed. The lowercasing is still useful for the device lookup, so the app makes a separate normalized copy, executes the tool with that copy, and echoes the original "Living Room" input in the history.